**Q: Our company has a parent Claude Enterprise organization with several linked orgs under it. Can one key look up a plugin that lives in a child org?**

Yes, with the right kind of key. `GET /v1/organizations/plugins/{plugin_id}` takes an optional `organization_id` query parameter. When your key has `read:org_audit` or `read:compliance_org_data` and was created for all of the parent organization's linked organizations, this parameter names a child organization of that parent to read instead of the organization the key was created in.

Give the value as the organization's UUID or as its `org_`-prefixed ID. The child must be somewhere the Plugins API is available, which rules out Claude Platform (Claude Console) organizations and those with HIPAA readiness enabled; otherwise you get a 404. The `read:compliance_org_data` scope works only while the Compliance API is enabled.